`Client` is imported from the root of the `anthropic` crate in the Anthropic Rust SDK quickstart, while `MessageCreateParams`, `MessageParam` and `Model` come from `anthropic::types::messages`. One nested `use` statement covers all four. The builder then receives `.model(Model::ClaudeOpus5_6)` for `claude-opus-5-6` and `.max_tokens(1000)`, and Claude's reply is printed through `message.text()` without looping over content blocks.

```rust
use anthropic::{
    Client,
    types::messages::{MessageCreateParams, MessageParam, Model},
};

#[tokio::main]
async fn main() -> anthropic::Result<()> {
    let client = Client::from_env()?;
    let params = MessageCreateParams::builder()
        .model(Model::ClaudeOpus5_6)
        .max_tokens(1000)
        .messages([MessageParam::user("Why is the sea salty?")])
        .build();
    let message = client.messages().create(params).await?;
    println!("{}", message.text());
    Ok(())
}
```